**Retiring a tunnel that Claude no longer needs**

When a private-network connection between Claude and internal MCP servers is no longer wanted, the first job is to read its tunnel ID, which the later archive request puts in its URL. On Docker Compose the ID is in a file, read with `sudo cat tunnel-data/tunnel-id`. On Kubernetes with Helm it is stored in a Secret:

```shell
kubectl get secret mcp-tunnel -n mcp-tunnel -o jsonpath='{.data.tunnel-id}' | base64 -d
```

Next the deployment is stopped, then the tunnel is archived via the Tunnels API, and the stored credentials are deleted last. These four steps make up teardown in MCP Tunnels (private beta).